`anthropic-java` and `anthropic-java-mcp` are declared together when a Java project wants the client-side MCP helpers, the Anthropic SDK functions that convert Model Context Protocol (MCP) types to Claude API types. The helper artifact needs Java 17 or later, though the base SDK supports Java 8. In Gradle, the two lines are:

```kotlin
implementation("com.anthropic:anthropic-java:3.27.0")
implementation("com.anthropic:anthropic-java-mcp:3.27.0")
```

Maven takes the same coordinates as two dependencies, each with `groupId` `com.anthropic` and version `3.27.0`, one per `artifactId`.